A built-in tool can disappear from a Claude Code subagent with no error message, even when the subagent's `tools` field names it. An error appears only if the `tools` list ends up resolving to nothing. Inherited tools are dropped the same way as listed ones. The cause is running in the background: Claude Code strips most built-in tools that aren't on the keep-list for background subagents, so a background subagent should not depend on them.